**Q: `/usage` or `/cost` in Claude Code: which one shows my spending first? I'm a subscriber and use fullscreen mode.**

Use `/cost`, which still starts with cost. Claude Code 2.1.326 (November 16, 2026) changed `/usage` in fullscreen mode so that, for subscribers, the plan limit bars appear before the session cost. In your setup, `/usage` therefore opens with the bars for your plan's limits, and the session cost comes after them. Pick `/usage` when you want to see plan limits first and `/cost` when you want cost first. The reordering of `/usage` was described for subscribers in fullscreen mode.